Accepting terms in Anthropic's Verification Portal can switch on zero data retention across many workspaces in one action. In the organizations serving a company's own customers, each workspace lacking 30-day retention gains access with ZDR to the Claude models covered by the terms. Since only eligible customers may be offered ZDR on those models, the company should read up on separating eligible traffic before its admin accepts. This behavior applies to companies with Legacy ZDR that accept the Platform Zero Data Retention terms.